**One endpoint truly depends on a custom `top_k`. What are my choices?** Everything else in our app is ready for Claude API version `2026-10-21`.

You have two. The first is to stop sending the parameter and accept default sampling. The second is to keep that one request on API version `2023-06-01`. Version `2026-10-21` rejects `temperature`, `top_p` and `top_k` with a 400 error, and no other setting replaces the consistency that a lowered `temperature` gave. Without an SDK, the version is the `anthropic-version` header you send. With an SDK, the latest major versions send `2026-10-21` and no longer have the three parameters, while earlier versions send `2023-06-01`. The choice matters only on models that accept non-default values, such as Claude Sonnet 4.6. Claude 4.7 and later models accept only the defaults.